**Q: My agent already delivers its final answer by calling a custom tool. I assumed adding a structured outputs schema on top would shave off more latency. Should I?**

Not if that tool already constrains the output. Structured outputs on the Claude API limit the reply to a JSON schema sent in `output_config.format`, and their latency benefit comes from removing the preamble and the retries for unparseable output. The Claude Cookbook's desk agent answers through a custom tool that constrains model output like structured outputs do, so a schema would save it nothing. Send a schema when the alternative is a free-text answer that would come with a preamble or need parsing. If you do, keep it stable, since a changed or rarely used schema pays a first-request wait again.